"Where do I even begin?" asks a student building a study-group app that needs permission to use Zoom. She has several documentation tabs open and no order to read them in. The `/setup-zoom-oauth` skill, part of the partner-built Zoom plugin in Anthropic's knowledge-work-plugins repository, gives Claude a five-step order for this work:

1. Determine the app model and who is authorizing whom.
2. Choose the correct grant flow.
3. Identify minimum scopes for the user flow.
4. Define token storage and refresh behavior.
5. Route into the deepest relevant reference docs only after the above is clear.

A grant flow is the way the app obtains authorization, and scopes are the permissions it requests. The detailed reading comes last by design, so the student's open tabs wait until steps one to four are answered. The skill's primary references are named oauth, general and rest-api.